**Worked example: pricing a Claude Haiku 4.5 workload**

A team classifies support tickets with Claude Haiku 4.5. Each month the job consumes 40 million input tokens and produces 4 million output tokens. Prices below are per million tokens (MTok).

*Base rates.* Haiku 4.5 charges $1 / MTok for input and $5 / MTok for output.

- Input: 40 × $1 = $40
- Output: 4 × $5 = $20
- Total: $60

*Batch API.* Batch requests are discounted 50% on input and on output, so the same volume costs $20 + $10 = $30.

*Prompt caching, without batching.* Haiku 4.5 has three caching rates: a 5-minute cache write costs $1.25 / MTok, a 1-hour cache write costs $2 / MTok, and a cache read costs $0.10 / MTok. Suppose the 40 million input tokens divide into 2 million 5-minute cache writes, 30 million cache reads and 8 million ordinary input tokens.

- Writes: 2 × $1.25 = $2.50
- Reads: 30 × $0.10 = $3
- Ordinary input: 8 × $1 = $8
- Input total: $13.50

Had those 2 million tokens been 1-hour writes, that line would be $4.

The $0.10 read rate is 10% of the Haiku 4.5 base input price, but that percentage does not hold for every Claude model. Reads cost 5% of base input on Claude Opus 5.6, Opus 5.5, Sonnet 5.6 and Sonnet 5.5, and 2.5% on Claude Fable 5.2, Mythos 5.2, Fable 5.1 and Mythos 5.1.